Someone who wants to watch a repository's Git history while chatting with Claude can look for a plugin built for that purpose. The Claude marketplace lists one that puts a live view of the Git history right beside the chat. That plugin is called Branchline, and its marketplace page is claude.com/marketplace/plugins/branchline.